Tokens that a user never gets to keep can still cost money on the Claude API. If Claude has streamed part of a reply and a safety classifier then stops it, the app replaces that text with a notice, yet the input and the output so far are billed. A refusal that comes before any output is a separate case with its own pricing description. The billed case here is a streaming refusal partway through the stream.